**The `x-should-retry` header and same-plugin writes**

The `x-should-retry: true` header, paired with `503`, can appear on installation-setting writes in the Plugins API for Claude Enterprise when several of them reach the same plugin simultaneously. An installation setting determines who can use an organization-owned plugin, either organization-wide or for one group. This refusal is separate from the API's rate limits. Wait a second or two and send the refused write again, and issue writes for a single plugin one at a time.